**Q: If a caller only has the `user` role in self-hosted Claude Managed Agents, the code their agent runs is stuck with those same limits, right?**

Roles don't extend that far. A role limits only the requests that a caller makes with their own token. Code that an agent runs can call the server with any credential that its sandbox holds.

An environment key is the credential to watch, because it can read events and post tool results in every session in its environment. Agent code in a sandbox holding that key could do the same. Run each session in a sandbox of its own, and keep the environment key out of that sandbox. The get-started stack and the Kubernetes deployment stack both do this.